`request_uri` is the value your app uses in the browser redirect after a pushed authorization request (PAR) in Claude Platform OAuth (beta). Your back end obtains it by sending the authorization parameters to the PAR endpoint, `https://auth.claude.com/v1/oauth/par`. If a `request_uri` has expired or was already used, `auth.claude.com` shows an error page and doesn't redirect the browser back to your app. The fix is to start over with a new pushed authorization request.